Blocking the default-allowed Anthropic hosts at Claude Code's self-hosted Agent Proxy for sessions whether or not a bundle covers them calls for a request hook; verify how the hook matches hosts. A block placed in a Claude Tag bundle reaches fewer sessions unless configured further. For claude.ai/code sessions, cloud scheduled tasks, and other sessions that run outside Slack under a person's own claude.ai account, the bundle's block takes effect when the bundle has its **Everywhere** switch turned on.